While comparing setups with a teammate, a mobile developer runs `claude mcp list` and sees `${API_BASE_URL}` in a server's address where he expected a real hostname. He thinks the substitution is broken.

This is how Claude Code displays references. For an MCP (Model Context Protocol) server in local, project, or user scope (the three levels at which a person can configure one), a `${VAR}` reference appears by name and its resolved value is not shown. That applies to the URL or command line in the server's `/mcp` detail view, and to the output of `claude mcp list` and `claude mcp get`. Seeing the name there is no sign of failure; a checkmark on the server's row in `/mcp` confirms the connection.

Servers that an organization provides through the `managedMcpServers` setting display differently: those same places show only the URL's host.